**Matching `key_hash` against a decoded signature line**

`key_hash`, eight lowercase hex digits in each entry of the verifier key set, links a key to a checkpoint signature in the Access Transparency transparency log (beta, Compliance API). Base64-decode the value at the end of a signature line and compare its first 4 bytes with the `key_hash` values you hold. The matching entry supplies the key, and the bytes from the fifth onward are the signature to verify. Two kinds of line are ignored: one that names an origin other than yours, and one whose key hash you do not hold.